A team lead maintains a spreadsheet of Claude Code versions across her team's laptops, scripts, and editors. Everyone connects directly to the Anthropic API, and she wants to know which installs are new enough for Anthropic's side to check actions.

The feature is server-side classifier review in auto mode: Claude Code asks the server to review actions instead of sending its own classifier requests. On a direct connection it arrives as Anthropic rolls it out, and the minimum version varies by session type.

Interactive terminal sessions need v2.1.271 or later on Pro, Max, Ultra, and Team plans, but v2.1.278 or later on Enterprise plans and Claude API accounts. Sessions run with `-p` and those in the VS Code extension need v2.1.278 or later. Agent SDK and desktop app sessions need v2.1.281 or later.